A script that needs to look up how much Claude API throughput an organization or one of its workspaces is currently allowed can fetch those limits programmatically. Code can also set a workspace's rate limits, on platforms that support per-workspace rate limit configuration (Claude Platform on AWS does not). Both tasks, reading organization and workspace rate limits and setting the workspace ones, belong to the Rate Limits API.